Apologies for placing an order, excess explanation and pleasantries the owner would never write are all kept out of an email to a supplier. What remains is brief: the items ordered or a pointer to the attached PO (purchase order), the needed-by date with a reason when timing is tight, any availability, substitution or price question, and the owner's preferred form of confirmation. Claude drafts vendor emails to this standard under the inventory-planner skill in Anthropic's Small Business plugin.